Did this tool call really come from Claude's script, and are my related requests landing in the same container? Both doubts are common after enabling programmatic tool calling on the Claude API, where code running through the code execution tool (`code_execution_20260120` or later) invokes your tools. For the reuse question, watch the container IDs from one request to the next. For the origin question, look at the `caller` field, which confirms a programmatic call.